**Worked Example: An srt Configuration with Awkward Folder Names on Linux**

Suppose a Linux machine has the folders `/work/[WIP] project`, `/work/[WIP] project/keep` and `/work/build*`, and Anthropic Sandbox Runtime (srt) is configured this way:

```json
{
  "filesystem": {
    "denyRead": ["~/.ssh", "/work/[WIP] project/**/.env", "/work/build*/**"],
    "allowWrite": ["./src", "/work/[WIP] project/keep", "/work/[WIP] project/*.ts"]
  }
}
```

`~/.ssh` and `./src` are simple. The `~` expands to the user's home directory, and `./src` is relative to the current working directory. The other entries are absolute paths.

`/work/[WIP] project/**/.env` holds glob characters, and the part holding the brackets exists. srt reads it as the pattern it is and also as `**/.env` beneath the real folder. Being a deny, it covers both readings.

`/work/build*/**` should be rewritten as `/work/build*`. A `*` or `?` in a folder's name matches itself as a pattern, as do unpartnered brackets and brackets that spell no set (`[user-id]`). The deny ending in `/**` is thus applied as a pattern, every entry beneath the directory keeps its own mask on Linux, and an `allowRead` beneath it would open only what is created later. The srt README recommends omitting the `/**` in this case.

The last two `allowWrite` entries end differently. `/work/[WIP] project/keep` is the name of an existing path, so that path is applied. `/work/[WIP] project/*.ts` is a pattern beneath the folder, and since `allowWrite` and `denyWrite` take no patterns on Linux, it is skipped. `getLinuxGlobPatternWarnings()` names both of them: it lists every write entry with those characters that is not marked literal, plus every read entry whose pattern is skipped, whether or not the entry is applied as a path.